An admin assigning a centrally authorized Claude connector can pick any custom role by itself, but the four built-in roles come as a set: one option, "User, Admin, Owner, Primary owner," covers all of them together. That selection happens while configuring Enterprise-managed auth, available on Team and Enterprise plans, on the Roles step of the connector's Managed authorization setup.